**I'm building something that needs the spoken words from a Zoom meeting as text. I assume `chat_file` is the transcript I want?**

No, `audio_transcript` is the type to look for. The REST API recordings reference in the Zoom plugin, part of Anthropic's knowledge-work-plugins repository, describes `chat_file` as the chat transcript and `audio_transcript` as a VTT transcript. These are two of the four recording file types that it lists besides the speaker, gallery and screen-share views. The remaining two are `audio_only`, an audio file in M4A format, and `timeline`, the meeting timeline. All four belong to the multiple file types that a Zoom cloud recordings response includes.